Swift LSP, the Claude Code plugin built on Apple's SourceKit-LSP language server, is used in two steps. First, the developer installs Swift, through Xcode on macOS or from swift.org on Linux. Second, they open any Swift project. The language server then activates automatically once they work with `.swift` files, providing code assistance as they develop.